A bicycle parts wholesaler asks its one developer for an assistant that checks stock through the warehouse system, considers the result, and decides what to look up next. He has never built an agent and would like to start from something small and close to his problem.

The thinking documentation for Claude Platform offers an example named "Build an agent that thinks across tool calls". It builds a small inventory agent that reasons between tool calls and keeps its reasoning from one turn to the next. He can find it at https://platform.claude.com/docs/en/build-with-claude/thinking/examples/think-with-tools-across-turns.

Thinking, the work Claude does before answering, helps most when an answer depends on steps, and agent work is one such case. While adapting the example, he needs to store the thinking blocks from Claude's responses and send them back, which is required during a tool loop.